**Q: My cleanup script calls `client.Beta.Bedrock.Agents.Delete` and it won't compile. Surely I can delete an agent, since deleting sessions works fine?**

That method doesn't exist. In the Anthropic Go SDK, the beta resource `client.Beta.Bedrock.Agents` has five methods: `New`, `Get`, `Update`, `List` and `Archive`. Sessions under `client.Beta.Bedrock.Sessions` do have a `Delete`, but agents do not, so your script can archive an agent but cannot delete it through this resource.

`Archive` takes a context, the agent ID and an `anthropic.BetaBedrockAgentArchiveParams` body. It sends POST /v1/agents/{agent_id}/archive and returns `*anthropic.BetaManagedAgentsBedrockAgent` plus an `error`.

```go
// body is an anthropic.BetaBedrockAgentArchiveParams
agent, err := client.Beta.Bedrock.Agents.Archive(ctx, agentID, body)
if err != nil {
	return err
}
```